Untested pairings of Claude model and effort level can remain on the list when a cost-reduction search backed by an eval is already done comparing them. What matters is their projected cost. If none of these unprobed cells projects below the current best setting, known as the incumbent, and the extension trigger has not fired, the incumbent's model and effort level are the result. Both conditions are required, so a quiet trigger alone is not enough. The stage that ends by its own logic in this way is the model×effort walk.